816 × 1056 is the size of each artboard on a differentiated lesson's Design canvas, matching a US-Letter page, and one artboard corresponds to one sheet of paper. A two-page Group A worksheet thus needs `worksheet_group_a-p1` and `worksheet_group_a-p2`, names made from document and page number, placed from left to right in the order they are read and titled with the plain name. Tall or flowing pages are ruled out for worksheets. These requirements belong to the `k12-lesson-differentiation` skill in Anthropic's k12-teacher-skills repository.